Setting up a new laptop for a contract job, freelance developer Ingrid wants Rust code intelligence in Claude Code. She has two practical questions: which tool handles the installation, and whether she must switch something on each time she opens a project.

The marketplace listing for the Rust Analyzer LSP plugin answers both. It gives three routes for installation: rustup, Homebrew, or a package manager of her own. Ingrid can pick whichever is already on her machine. On the second question, the listing says that once installed, the plugin automatically activates when working with Rust files, so it describes no separate step for turning it on. The plugin integrates rust-analyzer, the official Rust language server, with Claude Code.